Why don't most new Claude API features need extra integration work before they reach Claude Platform on AWS? The operator is the same on both sides, namely Anthropic. A developer should still check the platform's documented feature limitations, which hold the exceptions. To try a feature that is in beta, the request includes what it would on the first-party Claude API, the `anthropic-beta` header.